Priya runs operations at a small design studio. Every Monday she reads through team discussions, copies action items into Asana by hand, and then answers the same question from three people: "Where are we on the rebrand?" She would like the assistant her team already talks to in its channels to handle both chores.

Claude Tag with its Asana connector covers this. Once an admin connects Asana, Claude can file tasks and pull project status in any channel where the Asana connector is on. Priya's colleagues can ask Claude in such a channel to file a follow-up task or report how a project stands. The condition is the channel: these abilities are available where the connector is on. An admin adds it under **Organization settings > Claude Tag > Claude's connectors**, using a personal access token from a dedicated Asana seat for Claude.